**Q: Isn't `content` meant for the model and `structuredContent` meant for code? I thought the field already told you who an MCP tool result is for.**

The Model Context Protocol's Core Primitives Working Group describes it differently. In its "tool result audience" problem, `content` and `structuredContent` encode a result's format and leave its destination open, so the field doesn't settle who should receive the data. That matters because four consumers can each need different data from the same call: the model, programmatic code, an MCP App view, and the user. The group's work on this problem covers keeping audience (who a result is for) distinct from format (how it is encoded) in the result contract.